The head of infrastructure at a bicycle-parts distributor sees two ways to reach Claude that both involve Amazon's cloud. He assumes they are interchangeable and that, in both, Amazon alone processes what employees type.

They differ on exactly that point. Claude Desktop on third-party (3P) is a deployment mode that routes all inference through a provider the organization configures, and it supports both Claude Platform on AWS and Amazon Bedrock.

On Claude Platform on AWS, users' conversations are sent to Anthropic and governed by Anthropic's Commercial Terms of Service. On Amazon Bedrock, inference requests go directly from the user's machine to the configured regional endpoint, and Amazon Bedrock governs data handling.

An organization that needs AWS to be the sole data processor should use Amazon Bedrock. For that arrangement, he prepares Amazon Bedrock as the inference provider and points the Claude Desktop configuration at it.